**The results in my Claude project vary a lot from one chat to the next. My instructions basically say "write good marketing copy." What am I doing wrong?**

That instruction is too vague, and vague instructions lead to inconsistent results. Project instructions tell Claude how to behave in every conversation within a project, so they should be clear and specific about what you want. For marketing work, that could include context such as "This project is for creating marketing content for our B2B software product," a tone preference such as "Use a professional but conversational tone. Avoid jargon when possible," and a concrete requirement such as "Always include a call-to-action at the end of marketing copy." Click "Save instructions" once you've rewritten them.